A creation command for a real-estate listing assistant has grown into one enormous line: a name, a nested tool list, and three paragraphs of instructions pasted between quotes. Nobody on the team wants to edit it.

The `ant` CLI for the Claude API accepts request data in three ways, and the shape of each piece decides which one to pick:

- **Flags** suit scalar fields and short structured values, such as the name and model.
- **A stdin document** in JSON or YAML suits nested or multiline bodies, such as the tool list.
- **`@file` references** pull a file's contents into a string or binary field, such as the instructions.

One call to the beta agents resource can combine them:

```bash
ant beta:agents create \
  --name "Listing Assistant" --model '{id: claude-opus-5-6}' <<'YAML'
system: "@./prompts/listing.txt"
tools:
  - type: agent_toolset_20260401
YAML
```